Watching the agent works on first connection to an astronomy club's observing-night planner, yet the separate "resume" routine sits there and prints nothing. Comparing the two PHP functions shows one difference: the resume routine leaves out the HTTP client option. A Claude Managed Agents session's event stream is open-ended, and PHP's default buffered PSR-18 client never returns on it. Every `streamStream()` call in the PHP SDK's beta namespace needs a streaming transporter, which is an HTTP client created with streaming turned on, and a stream reopened on reconnect is no exception.

```php
$streamingClient = new GuzzleHttp\Client(['stream' => true]);

$stream = $client->beta->sessions->events->streamStream(
    $session->id,
    requestOptions: ['transporter' => $streamingClient],
);
```

The option belongs on `streamStream()` only. Other calls, such as `events->list()` for the history, keep the default client. Guzzle is installed with `composer require "anthropic-ai/sdk" "guzzlehttp/guzzle"`.